After moving her analytics team to centrally installed Claude programs on a Linux server, Hyun-woo's manager expected the home directories to shrink. Two weeks later, Hyun-woo checks disk usage and sees the same program files under each analyst's account. He suspects that the rollout failed.

Leftover files are expected. Before `sshHostProgramsPreinstalled` was turned on, Claude Desktop placed its programs for SSH remote sessions in `~/.claude/remote/srv/` and `~/.claude/remote/ccd-cli/`. Claude Desktop doesn't clean up those copies once the key is on, so they remain until someone deletes them.

To see whether the key is working, Hyun-woo looks in `ssh.log` in each device's logs directory for the line `two programs preinstalled on SSH hosts`. To reclaim the space, he waits until every device that connects to the host has the key on and no work runs from the copies. Each analyst then removes their own copies; he doesn't delete them as root.